**Which definition wins when an MCP server is duplicated**

A local-scoped definition of a Model Context Protocol (MCP) server beats a project-scoped one in Claude Code, and project scope in turn beats user scope. Below those three scopes come servers bundled with plugins, followed by claude.ai connectors. The session type can flip that final pair: connectors outrank plugin-provided servers in VS Code sessions, Agent SDK sessions and `claude -p` runs. This ranking is Claude Code's scope hierarchy and precedence.